# From laptop to pipeline: how credentials change as a project moves

A project on Claude Managed Agents (beta) using the Claude API often runs in several places over its life, and the suitable way to authenticate depends on the place.

**Stage one: local development.** Signing in with the `ant` CLI is the recommended method. A developer with Go 1.26.11 or later can build the CLI from source, extend `PATH` if `$(go env GOPATH)/bin` is not on it already, and sign in:

```bash
go install github.com/anthropics/anthropic-cli/v2/cmd/ant@latest
export PATH="$PATH:$(go env GOPATH)/bin"
ant auth login
```

The second line is needed because `go install` writes the binary to that directory. Afterwards the Claude SDK and the CLI both use the signed-in credentials with no further configuration.

**Stage two: trying an API key.** A Claude API key is an alternative to signing in. Create the key, then export it:

```bash
export ANTHROPIC_API_KEY="sk-ant-..."
```

The SDK and `ant` read this variable automatically, and the export ends with the shell session. A developer who starts with a key and never installed `ant` must still install it before running CLI examples.

Mixing the two stages has an effect worth knowing. While `ANTHROPIC_API_KEY` is set, the credentials from `ant auth login` are no longer used automatically by either tool. In a shell without the variable, the sign-in applies automatically again.

**Stage three: CI or a server.** For code that runs in CI, or on a server with an identity provider, set up Workload Identity Federation instead of the CLI sign-in.